**Names and descriptions decide which MCP tool gets called**

When a staff member asks Claude for a meeting room, Claude picks among an MCP server's tools by reading the name and description of each. That makes two checks worth doing before the server is connected: confirm that no tool you wrote is missing, and confirm that each description plainly states the tool's job. Read them the way Claude would. The place to do it is the MCP Inspector, which shows the list in its Tools tab in the browser or prints it on the command line.